"Anti-Patterns to Avoid" is a list of five habits in the Debugging Guide of the archived repository anthropics/riv2025-long-horizon-coding-agent-demo, each paired with a correction for the demo's coding agent:

- Making multiple changes at once: change one thing, test, repeat.
- Ignoring error messages: read the full stack trace.
- Assuming without verifying: always confirm with logs or tests.
- Fixing symptoms not causes: ask "why" until the root cause is found.
- Skipping git commits: commit working states before risky changes.